"What exactly comes in the package, and where does the server part run?" A desktop support lead at an architecture firm asks this about every add-on before her team adopts it, and she is now looking at one that would let staff manage the firm's cloud security from Claude.

For the Zscaler plugin in the Claude marketplace, the answer has three parts. First, it includes the Zscaler MCP Server, which the listing marks "Runs on your computer", so the server runs on the user's own machine. Second, it includes skills, such as `easm-review-attack-surface` for reviewing the external attack surface and `zcc-generate-logout-otp` for producing a one-time logout password. Third, it includes slash commands, which are commands whose names begin with a slash, such as `/app-health`, `/audit-ssl` and `/check-access`.